**Q: PulseAudio won't start. Zoom Video SDK, Linux. Fix?**

Kill whatever instance exists, start a fresh one, then check its status. That is the sequence the Zoom plugin's Linux PulseAudio guide (video-sdk skill, anthropics/knowledge-work-plugins repository) gives for the issue it calls "PulseAudio not starting":

```bash
# Kill existing instance
pulseaudio --kill

# Start fresh
pulseaudio --start

# Check status
pulseaudio --check
```

Getting it running matters here because the Zoom Video SDK for Linux requires PulseAudio for raw audio functions, and audio raw data callbacks will not work without it.